# Practice Problems: Price, Cache and Capacity on the Latest Claude Models

**1. Rank the bill.** A job uses 3 million input tokens and 0.5 million output tokens. What does it cost at base prices on the Claude API?

*Answer.* Claude Fable 5.2 ($8 input, $40 output per million tokens) costs $44. Claude Opus 5.6 ($4 / $20) costs $22, and Claude Sonnet 5.6 ($2 / $10) costs $11. Claude Haiku 5.5, priced from $0.10 and from $0.50, starts at $0.55. Batch API requests are 50% off, so the Sonnet 5.6 total drops to $5.50 there.

**2. Find the error.** A spreadsheet prices every prompt cache read at 10% of base input.

*Answer.* Among the four latest models, 10% is right only for Claude Haiku 5.5. Claude Opus 5.6 and Claude Sonnet 5.6 charge 5%, as do Opus 5.5 and Sonnet 5.5. Claude Fable 5.2 and Fable 5.1 charge 2.5%. The spreadsheet needs a rate per model.

**3. Does it fit?** An archive of 650,000 words is to go into one Claude Opus 5.6 request.

*Answer.* By the rough estimate, no. All four latest models have a 1M-token context window, which holds about 555k words or 2.5M Unicode characters on the current tokenizer. The figure of about 750k words belongs to models that predate the tokenizer introduced with Claude Opus 4.7.

**4. Which latest model can return 200k tokens?**

*Answer.* All four stop at 128K output tokens on the synchronous Messages API. The Message Batches API allows up to 300k with the `output-300k-2026-03-24` beta header on Claude Haiku 5.5, Sonnet 4.6, Sonnet 5, Sonnet 5.5, Opus 4.6, Opus 4.7, Opus 4.8, Opus 5 and Opus 5.5. Of the latest four, only Haiku 5.5 is on that list.